After pasting a long block of JSON settings into the Enterprise Admin Console, Ahmed suspects that some entries do nothing on developers' computers. He has been testing them one by one in Claude Code.

A faster route is to have a signed-in developer start `claude`, run `/status`, and look for the **Managed settings (remote)** row. Claude Code shows this row only when it has something to report about the console settings. When present, the row gives the cause of any problem and names the settings in the JSON that Claude Code ignored. It also names which settings that run commands Claude Code took from the JSON, and it says when **Allow local MCP servers** is off. If it reports that the organization's connection (its provider or gateway) `isn't used`, it names the cause of that as well.